**Named actions and delegated work in Claude plugins**

A developer designing a Claude plugin might want to offer an action that has its own name, or might want Claude to have a specialist available for handing off work. Each need maps to a different plugin component. The named action is packaged as a command, while the specialist that receives delegated work from Claude is packaged as an agent.